Marcus manages a gym and exported his member data to a CSV. He uploaded it in the Claude app, asked for a grid of how each pair of columns relates, and got exactly that: a correlation matrix. Now he is staring at the cells without knowing which to examine first.

One line in the prompt changes this. When Marcus adds "flag anything that surprises you", Claude supplies interpretation alongside the chart. It says which cells deserve attention and which cut against the expected story. Without that line, he gets the matrix and does the reading himself.

The flagged cells need checking before he acts on them. A striking cell can be real, a confound (another factor behind both variables) or a quirk of this sample, and the chart makes all three look alike. Follow-up prompts help Marcus tell them apart.